`metrics-queries` is the Honeycomb plugin skill, listed in the Claude plugin marketplace, for querying OpenTelemetry metrics datasets in Honeycomb. According to the skill's description, these datasets follow rules that differ from those for trace/event datasets. On metrics datasets, bare `COUNT`, `RATE_SUM`, `RATE_AVG`, `RATE_MAX` and `CONCURRENCY` are forbidden.